**Q: If I fetch the session itself instead of its messages, will the Compliance API give a more specific reason for a missing local session?**

It won't. For local sessions (those that run on users' machines), `GET /v1/compliance/apps/sessions/local/{session_id}` and `GET /v1/compliance/apps/sessions/local/{session_id}/messages` return one identical 404 `not_found_error` message, `Local session not found.`, whatever the cause. Any of four situations produces it:

- The session isn't in an organization your key can read, including IDs that belong to another parent organization.
- The session never existed.
- Zero data retention is in effect for the session.
- All of its activity has aged past the retention period of the organization that ran it.